# When to Pause EFS Setup and Contact Anthropic

Most of the setup for offering Enterprise Frontier Safeguards (EFS) to customers on Claude Platform is self-service, but some moments need a person at Anthropic. An Organization Admin should recognize these four.

**The portal gives no way to select Customer use.** The EFS card in the Verification Portal ought to mention your customers. Where it does not, **Customer use** must be chosen before the terms are accepted, and you cannot reverse it yourself afterward. If the option never appears, stop and ask your account team.

**Your organization processes PHI and no alternative is offered.** When the portal creates or links another organization for customer use, you finish setup in that one. When yours handles protected health information (PHI) and the portal presents no other, stop and ask your account team.

**The organization has a history of own-use EFS.** A **Configure** button on **Enterprise Frontier Safeguards**, on the Claude Console's Programs page, signals access. An organization that has, or once had, EFS only for its own use still needs the account team to confirm that it can offer EFS to customers. Companies with no account team contact the Anthropic sales team.

**Encryption keys has been missing for over a day.** This matters only if you want an optional customer-managed key. Check the Data retention page with **Organization** selected, and ask your account team or support if a day has passed. Hold off on registering the key or creating the workspace until it appears.

There is also one thing not to tell the account team. A company with both a Business Associate Agreement (BAA) and Legacy Zero Data Retention (ZDR) uses EFS in a new organization and does not confirm, by either route, portal or account team, that its current organization is free of PHI.